**Q: If I break usage down by model, do I need to translate the names before filtering on them? And will every row have a model?**

No translation is needed. With `group_by[]=model` on the Claude API's beta endpoint `GET /v1/organizations/analytics/usage`, `group.model` gives the model name in the form the `models[]` filter accepts, for example `claude-opus-5-5`. You can pass it straight back:

```
GET /v1/organizations/analytics/usage?starting_at=2026-03-01T00:00:00Z&models[]=claude-opus-5-5
```

Not every row has a model, though. The field can be null on grouped rows that aren't attributed to a specific model, such as code execution or some flat fees. It is also null on all rows when `model` isn't in `group_by[]`.